# Questions and answers: third parties and Anthropic's BAA

**Can a HIPAA-ready Claude API organization use External MCP?**
Yes, External MCP (Model Context Protocol) is available there. Sending data to third parties through it falls outside Anthropic's Business Associate Agreement (BAA), however, and administrators who turn it on must ensure that their workforce uses it in compliance with applicable legal obligations.

**Is it different for connectors in Claude Enterprise?**
No. Third-party data flows through MCPs and Connectors are not covered, and the same goes for Claude in Chrome and for Enterprise Search ("Ask Your Org").

**Where do Skills stand in Claude Enterprise?**
They are available but not covered under the BAA.

**Does using Microsoft Foundry rule out coverage?**
That depends on the product. The Claude API through Microsoft Foundry is eligible with the HIPAA configuration enabled, in both Anthropic-hosted and Microsoft-hosted form, although some features, such as the Compliance API, are not available in Foundry. Claude Code through Microsoft Foundry is available but not covered.

**Can Claude Code be covered through another cloud or a gateway?**
No. Running Claude Code through Amazon Bedrock, Google Cloud's Agent Platform, an LLM gateway or a custom base URL is possible, but the BAA does not extend to it. The VS Code and JetBrains extensions for Claude Code are likewise available without coverage.